**Using Claude Code for paid work on a Pro account**

Samuel builds websites as a freelancer and uses Claude Code every day through his Claude Pro subscription. Since the work is for paying clients, he assumes he counts as a business user, so he starts reading Anthropic's guidance on deleting data sent via Team and Enterprise plans.

That guidance does not cover his account. Anthropic classes Claude Free, Pro, Max and Ultra as consumer products, and this includes cases where accounts from those plans use Claude Code. Running Claude Code from a Pro account leaves Samuel in the consumer category.

The Team and Enterprise deletion guidance is written for commercial products, such as Claude for Work and the Anthropic API. Samuel should instead read the separate guidance for consumer products in the Anthropic Privacy Center. The same holds for anyone using Claude Code from a Free, Max or Ultra account.